**A Claude Code command that declines from chat threads, routines and webhooks**

From September 28, 2026, one Claude Code command answered with only a brief refusal notice if a routine or webhook sent it, or if it was relayed out of a chat thread. A thread belonging to the user was no exception. Entering it through the terminal, `-p`, an SDK host, Remote Control or the Claude apps kept working unchanged. The command affected by this version 2.1.284 change was `/recap`.